**Keeping Sonnet as the worker while Opus supplies strategy**

An existing Python app that calls `claude-sonnet-5` keeps that ID in the request's outer `model` argument, because that slot names the model doing the work (the executor). The stronger model, here `claude-opus-5-6`, is named one level down, in a tool entry:

```python
import anthropic

client = anthropic.Anthropic()

response = client.beta.messages.create(
    model="claude-sonnet-5",  # executor
    max_tokens=16000,
    betas=["advisor-tool-2026-03-01"],
    tools=[{"type": "advisor_20260301", "name": "advisor", "model": "claude-opus-5-6"}],  # advisor
    messages=[{"role": "user", "content": "Design and build a small job scheduler."}],
)
print(response)
```

That entry is the advisor tool, a beta feature of the Claude Messages API that needs the beta header shown in `betas`.